The discovery agent in Tribe AI's Brand Voice plugin for Claude Cowork, defined in `agents/discover-brand.md`, searches platforms autonomously for brand materials. Tribe AI's README describes it as "autonomous but accountable" and lists this among the plugin's key design decisions. The accountable half of the phrase means that the agent "shows its work with provenance and conflicts."